**Q: Before I approve the Revyl plugin for my team, exactly which tools does it give Claude?**

The Revyl plugin for Claude provides six tools:

- `list_apps`
- `list_device_sessions`
- `open_revyl_workspace`
- `screenshot`
- `start_device_session`
- `stop_device_session`

Together they support what Revyl's Claude marketplace listing describes: listing the organization's apps and latest builds, opening the Revyl Atlas map of an app's screens and flows, seeing which device sessions are running, starting and stopping live iOS and Android cloud devices, and capturing screenshots of a running device. Building apps and running tests stay in the Revyl CLI. Because starting a device uses the organization's device time, Claude starts one only on request.